**Decision guide: compact, cut, fork or restart a Claude conversation**

Claude API models with preserved thinking, including Claude Fable 5.1 and Claude Sonnet 5.5, check thinking blocks against the history before them. Changing that history can invalidate the thinking, fail the prefix check and produce a 400 error. Choose by what you need.

| Goal | Approach |
|---|---|
| Shorten the history and keep recent thinking | On-demand compaction, within its conditions for kept thinking |
| Use your own summary, or cut with none | Remove the kept turns' thinking, or send `"drop_block"` |
| Clear old tool results | Context editing |
| Branch from the same history | Add the branch's instruction after the shared part |
| Continue under a different history | Begin from a summary |
| Delete a secret or personal data | Remove it everywhere, at the cost of thinking |

**Compacting.** The API writes the summary and hands back a compaction block. Open `messages` with that block, and take out the messages it covers.

**Cutting on your own.** The thinking in the kept turns turns invalid again with each new cut. Trim seldom, and take a large amount each time.

**Forking.** The branch's instruction belongs in its first new user message, or in a system message placed after that one on a model that accepts system messages. Thinking can't be carried into a conversation whose history differs, which is why such a conversation starts from a summary.

**Deleting.** Safety and privacy outrank valid thinking. Text you must delete has to leave the original message and all messages and summaries that repeat it. A compaction block containing the text is deleted outright and replaced by a summary you write.